Determining whether a SOX control operated effectively throughout the testing period is the objective of a document that lists test procedures and expected evidence, logs Pass/Fail for each sample, and notes each exception's description, root cause, compensating control and impact. A conclusion and lines for "Tested by" and "Reviewed by" close it. Its header identifies the control by ID, description, type, frequency, key status, assertions and period, leaving the owner for the tester to enter. This is the workpaper template generated by sox-testing, a skill in Anthropic's Finance & Accounting plugin.